**Idle connections and large `maxTokens` values in Java**

Certain networks might close idle connections after a while, which can leave a long Claude API request failed or timed out before Anthropic's response is received. The Anthropic Java SDK lessens this problem by pinging the API at intervals so the connection stays alive. Those pings reduce the impact, and a large `maxTokens` on a non-streaming request is still something to avoid. For requests that run long, the recommended approach is streaming.